A custom `instructions` prompt narrows what certain models read when they write a summary for threshold compaction, the beta Claude Messages API feature enabled by `compact_20260112` (header `compact-2026-01-12`). With it set, these models work from the visible conversation alone:

- Claude Fable 5.2 and Claude Fable 5.1
- Claude Mythos 5.2 and Claude Mythos 5.1
- Claude Opus 5.6 and Claude Opus 5.5
- Claude Sonnet 5.6 and Claude Sonnet 5.5
- Claude Haiku 5.5

Details found only in earlier thinking blocks are left out. Keep the default prompt when the summary needs them.